**Profile of the OpenAI SDK compatibility layer**

Classed as a stable Claude API feature, the OpenAI SDK compatibility layer accepts requests made with an official OpenAI SDK and has an Anthropic model answer them. Existing OpenAI SDK code needs only a few changes to use it. Anthropic built the layer mainly for testing and comparing what models can do. Its stable status does not make it a production tool: for most use cases, it is regarded as neither production-ready nor a long-term solution.